**Wain Kellum on profitability at scale**

Wain Kellum, CEO of Canto, argued that a level of profitability at scale that didn't seem realistic before is now possible, especially as agents get smarter and more autonomous, and that companies can reach it while still investing heavily in product innovation. In Anthropic's "Voice of the CEO" interview about Canto's use of Claude, he noted that every company he had been part of needed to become more profitable as it scaled, and that most had managed this over the decades. Canto sells digital asset management software.